`max_characters` is an optional field on the Claude API's text editor tool that caps the output of the `view` command. The tool's required declaration is:

```json
{"type": "text_editor_20250728", "name": "str_replace_based_edit_tool"}
```

In Java, the same tool is available through a typed `ToolTextEditor20250728` builder in `com.anthropic.models.messages`, and the other statically typed SDKs name their classes on the same pattern. The tool is schema-less, so the declaration has no `input_schema`.